A sports-results site has two Messages API jobs, one on Claude Sonnet 4.5 (`claude-sonnet-4-5`) and one on Claude Sonnet 4 (`claude-sonnet-4-20250514`). Both end the message list with a half-written assistant reply so that the model continues a match report in the house style. Pointed at Claude Sonnet 5.6 (`claude-sonnet-5-6`), both jobs fail.

That technique is called prefill, and Claude Sonnet 5.6 returns an error for it. The fix is to stop ending `messages` with a prefilled assistant turn. From either starting model, three other settings also return errors: thinking budgets, sampling parameters (`temperature`, `top_p`, `top_k`), and forced tool use (tool choice `any` or `tool`).

The largest change is that Claude Sonnet 5.6 always has thinking on, even when a request doesn't ask for it. Its price per token is lower than on both older models, while the same text yields about 30 percent more tokens.